To give Claude help with planning, building and debugging Zoom integrations, a user installs the directory `partner-built/zoom-plugin` from the repository `anthropics/knowledge-work-plugins` as a local Claude plugin. Anyone looking for the definitions of the bundled Zoom MCP connectors opens `.mcp.json`, while anyone looking for the manifest opens `.claude-plugin/plugin.json`. Both files belong to the Zoom plugin.